Rafael is adding sound controls to a sales team's in-browser call tool. His designer sketched a single microphone button, but he wonders whether silencing yourself and starting or stopping audio altogether are the same action.

In `@zoom/videosdk-react` they are handled separately. The Zoom plugin's React Hooks reference shows the `useAudioState()` hook returning two groups. Muting uses `isAudioMuted`, `toggleMute` and `setMute`. Starting and stopping audio capture uses `isCapturingAudio`, `toggleCapture` and `setCapture`.

```tsx
const {
  isAudioMuted, isCapturingAudio,
  toggleMute, toggleCapture,
  setMute, setCapture
} = useAudioState();

<button onClick={toggleMute}>
  {isAudioMuted ? 'Unmute' : 'Mute'}
</button>

<button onClick={toggleCapture}>
  {isCapturingAudio ? 'Stop Audio' : 'Start Audio'}
</button>
```

Rafael goes back to the designer with a layout of two buttons, one for Mute/Unmute and one for Start Audio/Stop Audio, each labelled from its own state value.